A clear sense of the functionality a Claude skill should support marks the end of the first stage of building it. Two sources of understanding lead there: examples that users give directly, and generated examples that users validate through feedback. Even a skill that already exists benefits from this work, so the only ground for skipping it is that usage patterns are already clearly understood. In the six-step process of skill-creator, the skill-writing guide in the anthropics/financial-services repository, this stage is Step 1, understanding the skill with concrete examples.